**When Claude Code's cost figures don't match the bill**

An organization with contracted rates will see Claude Code report costs at list price by default, unless a host application has supplied its own rate table. Claude Code has no way of pulling the negotiated numbers from the contract or the Claude Console, so an administrator has to enter them. The place to enter them is `modelPricing`, a managed settings key supported in Claude Code v2.1.242 and later.